`Close()`, `Next()`, `Current()` and `Err()` are the four methods that Go code calls on the server-sent events (SSE) stream returned by `client.Beta.Sessions.Events.StreamEvents` (Anthropic Go SDK, beta namespace). `Close()` is deferred right after opening. `Next()` moves to the following Claude Managed Agents event, and `Current()` hands that event back. `Err()` is consulted once the loop has finished and reports an error if there was one.

```go
stream := client.Beta.Sessions.Events.StreamEvents(ctx, session.ID, anthropic.BetaSessionEventStreamParams{})
defer stream.Close()
for stream.Next() {
    fmt.Println(stream.Current().ID)
}
if err := stream.Err(); err != nil {
    panic(err)
}
```